**How to verify and tighten Claude API federation for an AKS workload**

These steps apply to a pod on Azure Kubernetes Service that uses Entra Workload Identity with Anthropic's Workload Identity Federation. The pod obtains a Microsoft Entra token and exchanges it for an Anthropic access token under a federation rule, which lists what the token must match.

1. **Run the exchange inside a labeled pod.** Success at `POST /v1/oauth/token` is a `200` carrying an `access_token` prefixed `sk-ant-oat01-` plus `expires_in`, expressed in seconds.

2. **If it fails, work through the usual Azure-side causes.** Check for a mismatched issuer, a token lifetime above what the issuer accepts, a mismatched audience, and a mismatched claim name. In the last case the rule refers to a claim the token lacks, so it never passes.

3. **Check the lifetime.** Subtract `iat` from `exp` in the decoded Entra token. A result above 7,500 seconds, caused by a tenant token-lifetime policy or Continuous Access Evaluation (CAE) extending the `client_credentials` token, requires a higher `max_jwt_lifetime_seconds` on the federation issuer. Exchanges fail until that is done.

4. **Review the subject match.** A rule can use `subject_prefix` together with the `claims` map or instead of it. Supply the entire 36-character object ID. It selects a single subject because Entra `sub` values for these identities are fixed-length GUIDs, a trait of Entra's format that does not extend to `subject_prefix` generally.

5. **Add `claims.tid`.** The tenant is already pinned by the issuer URL. This second check protects against drift if the issuer record is edited later.

6. **Use one rule per managed identity.** Separate rules make it possible to cut off a single workload's access without touching the others, which a rule shared by several identities does not allow.